The decision tree in the instrument-data-to-allotrope skill's field classification guide, part of the Bio-Research plugin, has a branch for computed values that splits them by origin. When mapping to the Allotrope Simple Model (ASM), values computed from other measurements go to one document and values produced by a processing algorithm go to another:

```
A COMPUTED VALUE?
├── From other measurements → calculated-data-document
└── From processing algorithm → processed-data-document
```